An operations lead at a coaching company is tallying how many staff hours go into welcoming new members, and he wants a real example of someone cutting that time. Anthropic's case study on Wondr Health, a digital health company with a weight management program, reports one. Building early trust with a new participant historically took a Wondr human coach 30 to 60 minutes. Wonda, the coaching layer powered by Claude, turns that onboarding into a 10-minute guided conversation. According to the case study, the shorter start does not shorten the coaching relationship that follows it, because Wonda's conversation leads the participant on to a human coach. The figure describes Wonda's first phase, which had been built and tested and was heading into a beta rollout when the case study appeared.